**My Etsy monthly statement is a wall of little charges and I honestly can't tell what half the lines mean. Can Claude help me read it?**

The Product Pricing for Etsy plugin in the Claude marketplace has a skill for this, called `explain-etsy-bill`. Its listing says that it explains the fees and charges on an Etsy payment account or monthly statement, adds them up by type, and shows what is left. You get an explanation of the lines, totals grouped by kind of charge, and the remaining amount. The skill is intended for questions like yours, including when a seller asks why Etsy charged them or what a particular fee line means.